**Worked example: finding where a channel's guest policy comes from**

This example uses the `anthropic_beta_claude_tag_slack_channels` data source from the Anthropic Terraform provider. The provider is public beta software, and breaking changes may require configuration updates.

```hcl
data "anthropic_beta_claude_tag_slack_channels" "example" {
  slack_workspace_id = "T0123ABCD"
  include_inherited  = true
}

output "guest_policy_sources" {
  value = data.anthropic_beta_claude_tag_slack_channels.example.items[*].sources.guest_policy
}
```

The required `slack_workspace_id` argument takes Slack's identifier for the workspace. Setting `include_inherited` to `true` makes `settings` hold what applies in each channel once the settings levels above it are taken into account, and every member of `sources` then names the level a value comes from.

The output collects `items.sources.guest_policy` for each channel. This object reports which settings level supplies `guest_policy`, and its six read-only members are `default`, `slack_channel`, `slack_default`, `slack_grid_channel`, `slack_parent_channel` and `slack_workspace`.

Reading the `slack_grid_channel` member takes one extra step, since its values sit inside a read-only `slack` attribute that gives Slack's own identifiers for the channel under that other workspace. Two read-only strings are found there:

- `channel_id` is Slack's identifier for the channel. It begins with `C` or `G`, as in `C0456EFGH`.
- `workspace_id` is Slack's identifier for the workspace the channel is in. It begins with `T`, as in `T0123ABCD`.

The same `slack_grid_channel.slack` shape appears under `items.sources.environment_id` and `items.sources.instructions`.